An admin screen at an online school should show the essay-feedback jobs sent to Claude as message batches, which are groups of requests handled through batch processing. It shows only some of them, because the Java code reads the first page of results and stops.

With the synchronous client of the Anthropic Java SDK, `autoPager()` walks through the items one by one across every page and fetches further pages when it needs them. It works as an `Iterable` or as a `Stream`:

```java
BatchListPage page = client.messages().batches().list();

// Every batch, across all pages
for (MessageBatch batch : page.autoPager()) {
    IO.println(batch);
}

// Only the first 50
page.autoPager()
    .stream()
    .limit(50)
    .forEach(batch -> IO.println(batch));
```

The SDK supports Java 8 and later. `IO.println` follows JDK 25 style, so earlier versions use `System.out.println`.